GovTribe, the government procurement integration in the Claude marketplace, has five tools for federal contracts. They are Search_Federal_Contract_Opportunities, Search_Federal_Contract_Awards, Search_Federal_Contract_IDVs, Search_Federal_Contract_Sub_Awards and Search_Federal_Contract_Vehicles. All five names share the prefix Search_Federal_Contract_ and differ only in the final part, which names what is searched: opportunities, awards, IDVs, sub-awards or vehicles.